`distill_documents_into_knowledge_wiki.ipynb` is the runnable artifact of the knowledge-wiki quickstart, a Claude Managed Agents example in the `anthropics/claude-quickstarts` repository. The notebook sits in `managed-agents/knowledge-wiki` alongside `prompts/`, which holds agent prompts, and `utilities.py`, which holds the notebook's functions. Everything else in that directory exists to set the notebook up.